# One command or every command? Picking how long an `ant` setting lasts

Several authentication settings in the `ant` CLI have a lasting form and a single-command form. Decide how long you need the change, then choose from this table.

| Setting | Lasting form | One command only |
|---|---|---|
| API key | Store `ANTHROPIC_API_KEY` | Pipe a key and pass `--api-key-stdin` |
| Workspace for an organization-scoped personal or service account key | Set `ANTHROPIC_WORKSPACE_ID` | `--workspace-id wrkspc_01...` |
| Profile (a stored sign-in) | `ant profile activate <name>` | `--profile <name>` or an inline `ANTHROPIC_PROFILE` |

**Keeping a key.** The lasting form depends on your terminal. For bash:

```bash
echo 'export ANTHROPIC_API_KEY=sk-ant-api03-...' >> ~/.bashrc
source ~/.bashrc
```

Substitute `~/.zshrc` for zsh. On Windows, run this and then open a fresh terminal to get the value:

```powershell
setx ANTHROPIC_API_KEY "sk-ant-api03-..."
```

**Trying another key once.** `--api-key-stdin` replaces the usual key for that run alone. Piping has a side effect: in the latest `ant`, the request rules tied to profiles (credentials, base URL, signed-out profiles, missing profiles) apply only to commands that have no key or token piped in.

**Naming a workspace.** The CLI reads `ANTHROPIC_WORKSPACE_ID` automatically. Whether you use the variable or the flag, the value has to be a `wrkspc_...` ID.

**Changing profiles.** Signing in with `ant auth login --profile other-ws` is itself a lasting change, because it leaves `other-ws` active. Run `ant profile activate default` to go back. After that, either of these lines borrows `other-ws` while `default` remains in place for later commands:

```bash
ant --profile other-ws models list
ANTHROPIC_PROFILE=other-ws ant models list
```